**`betas` values for mid-conversation tool changes**

`inline-tools-2026-09-15` and `mid-conversation-tool-changes-2026-07-01` are the valid beta headers for adding and removing Claude tools between turns. They go with the `tool_addition` and `tool_removal` content blocks, which the SDKs type on `client.beta.messages`. Earlier previews had another header and other block shapes; both are deprecated. In this Python call, `tools` declares `get_forecast` with `"defer_loading": True` and `history` holds the prior messages:

```python
client.beta.messages.create(
    model="claude-opus-5-6", max_tokens=1024,
    betas=["inline-tools-2026-09-15"],
    tools=tools,
    messages=history + [{"role": "system", "content": [
        {"type": "tool_addition", "tool": {"type": "tool_reference", "name": "get_forecast"}},
    ]}],
)
```